Agents in Claude Managed Agents have no `thinking` field, the setting that a Claude Messages API request uses to pick a thinking type such as `"adaptive"` or `"disabled"`. Managed Agents makes that choice instead of the developer. Its usual pick is adaptive thinking, in which Claude determines whether and how much to think. An agent running on a Claude 4.5 model is handled differently: it gets extended thinking, where Claude thinks against a token budget, and that budget is fixed and can't be changed.